**Walk me through the second request in programmatic tool calling**

*Beginner here. My Go tool has `AllowedCallers` set and code execution sits next to it in `Tools`. After the Claude API responds, what do I look for and what do I send back?*

There are three things to get right.

1. A pending call to your tool comes back as a `ToolUseBlock`. Run the tool with its input.
2. The next request must carry the container id, or the API rejects it:

```go
Container: anthropic.MessageCreateParamsContainerUnion{
    OfString: anthropic.String(id),
},
```

3. The user message in that request must consist solely of `tool_result` blocks, with nothing else beside them.

The `id` comes from `response.Container.ID` on the earlier response. This runs on the non-beta `client.Messages.New`, with `CodeExecutionTool20260120Param` as the code execution tool.